Amara's document agent returns loaded instructions as a bare lump of text, with nothing to say where they came from or which folder a path like `scripts/extract.py` belongs to.

If an agent uses a dedicated activation tool for Agent Skills (a tool that takes a skill name and returns its content), it can apply structured wrapping, which puts the result in identifying tags. Amara's wrapper holds the `SKILL.md` body, the skill directory, a note on relative paths and a list of bundled files:

```xml
<skill_content name="pdf-processing">
# PDF Processing

[rest of SKILL.md body]

Skill directory: /home/user/.agents/skills/pdf-processing
Relative paths in this skill are relative to the skill directory.

<skill_resources>
  <file>scripts/extract.py</file>
  <file>scripts/merge.py</file>
  <file>references/pdf-spec-summary.md</file>
</skill_resources>
</skill_content>
```

Since the result states the skill directory, her skill catalog can omit the `location` field.